Taking a tool away from an agent completely and deciding when its calls go ahead are separate tasks in the Claude Managed Agents beta. The first is done by disabling the tool. The second belongs to the permission policy, which governs tools that remain enabled. Setting `always_ask`, for instance, makes calls wait for approval while the agent still has the tool.